A developer building a moving-company estimator has just corrected the AWS problem that made his bucket fail verification. He wants to confirm the fix without entering the bucket's details a second time.

The bucket is Amazon S3 customer-owned storage for Enterprise Frontier Safeguards (EFS), a beta that keeps a workspace's Sealed Safety Data in your own cloud account. The check that failed was **Test setup** in the Claude Console, with the message "Anthropic could not assume the verify role".

How he reruns it depends on the dialog. If it is still open, he clicks **Test again**. If he closed it, he clicks **Finish setup** in **Storage destinations**, which keeps the AWS account and bucket name he entered, and then clicks **Test setup**. A test that still fails goes to his Anthropic account team.